Someone who uses Claude through a Google Cloud project archives a workspace by authenticating with the output of `gcloud auth application-default print-access-token` and sending an empty POST:

```bash
curl https://claude.googleapis.com/v1/projects/$ANTHROPIC_GOOGLE_CLOUD_PROJECT/locations/global/claudeOrganization/invoke/v1/organizations/workspaces/$WORKSPACE_ID/archive \
    -X POST \
    -H 'Content-Length: 0' \
    -H 'anthropic-version: 2026-10-21' \
    -H "Authorization: Bearer $(gcloud auth application-default print-access-token)"
```

`$ANTHROPIC_GOOGLE_CLOUD_PROJECT` supplies the project and `$WORKSPACE_ID` the target workspace. This command is the Google Cloud (Anthropic managed) version of Archive Workspace, part of the Claude API's beta organization API.